A procurement lead at a hotel group has missed a cancellation deadline on a software subscription and wants the legal team's tool to catch the next one. That depends on the tool knowing where finished contracts are kept. In Anthropic's claude-for-legal GitHub repository, the commercial-legal plugin's cold-start-interview skill opens Part 4 with one infrastructure question, asked before any agreements are requested: "where do your fully executed contracts actually live?" It suggests a CLM (contract lifecycle management) system, a shared Drive folder, a SharePoint library or something else. The answer matters because two agents, deal-debrief and renewal-watcher, run weekly sweeps that crawl this location. Those sweeps look for recently signed agreements and upcoming cancel-by dates.